**Q: How do I fetch a specific version of an eligibility list from the Claude API?**

Send a GET request to the Get Eligibility List endpoint, which is in beta:

```
GET /v1/user_profiles/eligibility_lists/{eligibility_list_id}
```

The call reads exactly one version of an eligibility list, the one whose ID you put in the path. An eligibility list version holds the organizations that Anthropic has determined meet the definition in one of its policies.

Access is restricted. Only platforms that Anthropic has approved for this can call the endpoint, so having a Claude API key is not enough unless your platform has that approval.